**Keeping web search but removing image search in Claude Desktop**

An administrator of Claude Desktop on third-party (3P) may want Claude to keep searching the web through Brave while no longer fetching images, a capability of version 20.10192.0 or later. Adding `"WebSearch"` to `disabledBuiltinTools` would go too far, because that blocks web search entirely. The narrower control sits in the `toolPolicy` of the built-in `websearch` server's entry, where `image_search` is set to `"blocked"`:

```json
"toolPolicy": { "image_search": "blocked" }
```